# Adding a sign-in-protected server to a plugin

A plugin author who wants Claude Desktop on 3P to offer a remote MCP server adds an entry for it to the plugin's `.mcp.json`, written in Claude Code's format. A server that demands sign-in gets the same kind of entry, with no `oauth` field needed. If an author marks such a server with `"oauth": true`, Claude Code skips the server.